**Q: My Binder Gauntlet run just finished. Can I point to the back-tests as support that my designs are good? I assumed that was their purpose.**

That isn't what they are for. The back-tests page of Binder Gauntlet, Anthropic's skill for designing and checking de novo miniprotein binders, says to read its two back-tests "as a description of the instrument and a yardstick, not as evidence about any panel." One back-test sends known binders and presumed non-binders through the scoring screen, and the other is a reference panel for developability descriptors. Both were computed on the public PD-L1 sample target with open tools, and no design session was in the loop. They describe how the screen behaves on public proteins and give ranges to read your dossier against.